**Q: Did the way developers feed information to Claude Code change during 2026?**

It did, according to aggregate data Anthropic pulled on Claude Code usage from March to September 2026. Over that period developers became about twice as likely to have a tool server connected or to use a skill. Pasting text by hand moved the other way: developers became a third less likely to paste text into a prompt. Anthropic reported these figures while explaining why Claude Opus 5.5 is priced and trained for longer coding sessions that use more context.